**Q: We have a nightly job set up as a scheduled deployment on self-hosted Claude Managed Agents 0.20.0. Do I need to delete it before redeploying the previous release, or will it carry on firing?**

Neither. Scheduled deployments don't need any changes for the rollback, so leave yours in place. They won't run while you're on the older release, though, and they stay inactive until you upgrade again. Expect your nightly job to be skipped for that whole period. This differs from features such as session advisors or the `multiagent_20261001` type, which you must remove or change on your agents while 0.20.0 is still running.